BlackLine calls itself the Agentic Financial Operations Platform for the Office of the CFO, meaning the chief financial officer. In its own description on the Claude Marketplace, the company says the platform helps finance and accounting teams do three things: connect data, automate complex processes, and orchestrate work across the financial ecosystem.